**How to delete a Claude Platform user profile that is attached to a workspace**

A workspace records its attached user profile in the `user_profile_id` field. Until every workspace with a given profile attached has been archived, `DELETE /v1/user_profiles/{id}` fails with a `400`. The workspace steps here use the Admin API, which requires admin access. Archiving is also available in the Claude Console.

1. **Find the workspaces.** List your workspaces and go through all pages of the result, matching the profile's `uprof_` ID against `user_profile_id`. On Claude Platform on AWS, repeat the listing for each AWS account and region that you use.
2. **Deal with the stored data.** Copy out whatever you still need, and delete whatever you have to erase. Archiving leaves the workspace's files and message batch results in place, and you lose the ability to download or delete them afterward.
3. **Archive each workspace.** This step is irreversible, and all requests through the workspace stop.
4. **Delete the profile.** Route the request through a workspace that is not archived. Should the API answer with a `400`, do what the error message says. It can name a time to wait before you try again.

One trace remains when you finish. Each archived workspace keeps displaying the deleted ID in `user_profile_id`, and there is no way to clear that value.